**Reasons `client_aborted` and `oversize`**

`client_aborted` and `oversize` are two values of `provenance.reason` on `content_unavailable` messages in Compliance API local session transcripts (Claude Enterprise, sessions on users' machines). `client_aborted` occurs on assistant turns only: the client closed the connection or canceled the request before the response completed, and partial output already streamed to the client is not included. `oversize` means that one message went over the per-message size bound; the message is still returned, with an empty `content` array.